**Q: Most of my advertising is on LinkedIn. Am I right that Adspirer's Claude plugin can deal with lead gen forms there, as well as sponsored posts?**

That's right. The LinkedIn Ads tools in the Adspirer Ads Agent plugin handle three things: sponsored content, lead generation forms and audience targeting. You use them by asking in natural language. One example request from Adspirer's listing in the Claude marketplace combines sponsored content with targeting: "Set up a LinkedIn sponsored content campaign targeting CFOs in the finance industry." LinkedIn Ads is one of the four platforms that the plugin supports, together with Google Ads, Meta Ads and TikTok Ads.